# Analyzing Win/Loss Data in the competitive-brief Skill

Win/loss analysis is the study of why a company actually wins and loses deals. The competitive-brief skill in Anthropic's product-management plugin, published in the GitHub repository anthropics/knowledge-work-plugins, sets out how to work through that data once it has been gathered.

The skill treats the reasons behind wins and losses as something to follow over time, so that a team can see whether the patterns are changing. Deals are also segmented by type: enterprise versus SMB (small and medium business), new versus expansion, and industry vertical. From this data the analyst picks out the top 3-5 reasons for wins and losses.

Each reason belongs to one of two groups. Product reasons concern features and quality. Non-product reasons concern pricing, brand, relationship and timing. The skill also calls for a competitive win rate for each competitor, which is the percentage of deals involving that competitor that you win.

Six patterns are named as common:

1. **Feature gap.** The competitor has a specific capability that you lack, and it is a dealbreaker.
2. **Integration advantage.** The competitor integrates with tools the buyer already uses.
3. **Pricing structure.** A different pricing model can fit the buyer better, whether or not it is cheaper.
4. **Incumbent advantage.** The buyer stays with what it has because the switching cost is too high.
5. **Sales execution.** The deal turns on a better demo, a faster response or more relevant case studies.
6. **Brand/trust.** The buyer chooses the safer or more well-known option.